Hand-written tool loops in Java repeat the same chores on each pass: collect Claude's `tool_use` blocks, run the matching tools, wrap the outputs as `tool_result` blocks and send another request. That code earns its place when the application wants custom control over tool execution. Absent that need, the Anthropic Java SDK can execute the tools and return their results to Claude on the application's behalf, through the feature called the tool runner.